A 600k-word archive illustrates why word counts alone cannot confirm that text fits a 1M-token context window. Claude models that predate the newer tokenization hold about 750k words per 1M tokens, enough for the archive, and 200k tokens is roughly 150k words. Newer tokenization yields only roughly 555k words (2.5M Unicode characters) per 1M tokens, which falls short. The dividing line is the current tokenizer, introduced with Claude Opus 4.7.